**When the Admin API can't find the project or tag key you named**

A project tags request can name a project or a tag key that the Claude Admin API is unable to find. When one such target fails while other project tags calls (a beta feature, header `ce-project-tags-2026-10-09`) succeed, look at the ID that was sent, and consider which projects can have tags at all. The status that the API returns for this lookup failure is `404`.